**When a Claude Managed Agents create call with `initial_events` fails validation, is there a half-built session I need to clean up?**

There isn't. Validation in Claude Managed Agents (beta) is all-or-nothing here: one invalid event causes the whole request to be rejected, and no session is created.

A successful response is just as definite. Every event in `initial_events`, the list seeded at session creation, has been validated and persisted before the create response returns. Events are stored in list order, each with an ID assigned by the server. The result is exactly what you'd get by posting them to the send events endpoint immediately after creation, and the content rules for each event are the same as on that endpoint.